**Decision guide: single-message or batch moderation with Claude**

An application that moderates user content with the Claude API can send each message in its own request or group several messages into one prompt. Three questions guide the choice.

**Does the decision have to be immediate?** Batching is a cost-reduction technique for situations in which real-time moderation isn't necessary. If messages can wait, collect them, include them together in a single prompt's context and have Claude pick out those that need moderation.

**How many messages belong in each prompt?** Larger groups can be cheaper, at the possible price of a slight drop in quality. Expect to try several sizes before settling on the one that suits the application.

**How long can the reply become?** The `max_tokens` parameter caps the length of Claude's output, and a batch reply may need a higher cap. Anthropic's two Python examples show the difference. The function `moderate_message_with_definitions`, which assesses one message against categories paired with definitions, sets `max_tokens=200`. The batch function, `batch_moderate_messages`, sets 2048:

```python
response = client.messages.create(
    model="claude-haiku-4-5-20251001",
    max_tokens=2048,
    messages=[{"role": "user", "content": assessment_prompt}],
)
```

Here `assessment_prompt` is the string that holds the messages, the unsafe categories and the output instructions. The example picks `claude-haiku-4-5-20251001`, a Haiku model, for lower costs. Before raising `max_tokens` further, check the maximum number of output tokens for the chosen model in Anthropic's table of all models.